# Glossary: Terms for Claude Thinking in Tool Loops

These entries cover thinking with tool use on the Claude API, where Claude reasons and calls tools while producing one answer.

**Assistant turn.** Everything Claude does from a user's input until it delivers its full response. A loop of six requests and five tool calls is still one turn. One thinking setting governs all of it, so an application waits for the turn to end before it sends a different `thinking` value.

**Tool-result message.** A message with the role `user` that carries `tool_result` blocks. Despite its role, it extends the turn in progress instead of opening a new one.

**`redacted_thinking` block.** A second block type that travels with `thinking` blocks and goes back with the tool result in its original position. Code that returns `thinking` and omits `redacted_thinking` produces an incomplete turn, which can draw a 400 error.

**Interleaved thinking.** The behavior that changes where thinking blocks appear in a tool loop. It is not what makes chained tool calls possible, since Claude can chain calls with it or without it.

**Client tools and server tools.** The two kinds of tools that interleaved thinking covers. When server tools are in use, thinking blocks can sit between the calls inside a single response.

**Remark before a call.** A comment such as "I'll check the calendar first." It arrives as a `text` block or, on some models, as a progress update.

**Progress update.** The form that such a remark takes when a model places it inside a `thinking` block. A parser that searches only `text` blocks misses the remark on those models.